# Protecting session work during a self-hosted runner rollout

Updating Claude Code self-hosted runners (public beta, Team and Enterprise plans) involves restarting or replacing the processes that host cloud sessions. Safeguards at four points in the rollout keep session work from being lost.

## Before the rollout: test one runner

For any move to Claude Code v2.1.345 or later, a single runner in a test environment gets the update first. On that runner, verify three things: a session can commit, a session can push, and a session can resume. Next, make the changes that apply to your setup. The rest of the fleet waits until those are done.

## Before the rollout: cover every exit

Two of those changes concern unsaved work. Your `post-session` hook should save it for every exit reason, not only some of them. If your runners start with `--push-outcome-on-release`, arrange for each session to get a new disk.

## During the rollout: push before restarting

The update for auto mode, whose checks are moving from Claude Code to the server, is also tried on one test runner first. When you apply it to the remaining runners, have sessions push their work before you restart anything. On-demand runners, the ones a `spawn-runner` hook boots, aren't restarted at all.

## If the auto mode update breaks sessions

Roll back in this order:

1. Have the sessions push their work.
2. Undo the changes made for the auto mode update.
3. Restart the runner when it's idle.

This rollback works only until February 16, 2027, which is also the date by which runners should be updated. Finishing the update ahead of that date leaves the rollback available while you look for problems.